**Why a rewind in Claude Code can report skipped paths**

When a tracked path is a symlink or a hard link, restoring or deleting through it reaches the file behind the link. Claude Code 2.1.216, dated July 20, 2026, stopped performing restores and deletions through either kind of link and began giving a count of the paths passed over. The command whose behavior changed this way was `/rewind`.